**Q: I assumed an LLM judge would fail any answer that isn't worded like the reference. Is that what happened in Anthropic's RAG cookbook evaluation?**

No. In the recorded end-to-end evaluation of the Claude Cookbook guide on retrieval augmented generation (RAG), published July 2, 2024, the Claude 3.5 Sonnet judge graded on substance. Answers that differed in wording from the reference (the Correct Answer), or that added detail without contradicting it, were generally marked correct. One answer gave HTTP status 529 for `overloaded_error` in less formal language than the reference and passed. Answers that missed critical information or contradicted the Correct Answer were marked incorrect. An answer that left out the required `index` field of a text delta event failed for that reason. Extra detail was usually accepted, though not always.